Two MCP servers run in the release's namespace and rely on the default rule that allows all pods there. The install is a Claude Enterprise MCP tunnel on Helm with the egress policy on, and you now need to list a third server. Listing only the new one ends the default rule, so all three have to be entered. The top-level chart value that holds these entries is `networkPolicy.egress.mcpServers`.